A customer-managed encryption key that becomes unusable has a limited effect on Compliance API local session data. It produces persistent "Captured content is temporarily unavailable" 503s for the transcripts of the organization that uses the key, and nothing beyond that. Transcripts in other linked organizations stay available, and session metadata is unaffected everywhere. Contact your Anthropic representative about this case only if the error continues while the key is usable, and include the `request-id` response header.